**One route for Zoom's validation request and ordinary events**

A single Node.js route can answer Zoom's setup-time URL validation request and also receive other webhook events. It branches on the event name. For validation, it computes a hex HMAC-SHA256 of the token using the webhook secret token and returns both values:

```javascript
if (event === 'endpoint.url_validation') {
  const hashForValidation = crypto
    .createHmac('sha256', WEBHOOK_SECRET_TOKEN)
    .update(payload.plainToken)
    .digest('hex');
  
  return res.json({
    plainToken: payload.plainToken,
    encryptedToken: hashForValidation
  });
}

// Handle other events...
res.status(200).send();
```

Anything else falls through to the 200 response. Here `event` and `payload` come from `req.body`. This code is the body of the `app.post('/webhook', ...)` example in the partner-built Zoom plugin for Claude.